Players of a fantasy role-playing game chat with a tavern keeper powered by the Claude API. Every request resends the same long block of world lore and character rules, followed by one short player line. Replies feel slow, and the bill grows with each conversation.

Prompt caching addresses both symptoms. It caches prompt content and reuses it, reducing latency by up to 80 percent and costs by up to 90 percent. The feature launched as a beta in the Claude API on August 14, 2024, and has been available without a beta header since December 17, 2024. The developer keeps the unchanging lore at the start of the prompt and sets a cache breakpoint, the marker for the content to cache. Since January 15, 2025, setting a breakpoint makes the API read automatically from the longest previously cached prefix.